Suppose a developer on the Claude API can tell automatically whether each task succeeded, and wants the cheapest point on the curve of accuracy against cost. Choosing one value of the effort parameter (which sets how much the model thinks, calls tools and verifies its work) for everything is not the cheapest answer. It is cheaper to make a first pass at low effort and then send just the failed tasks through at higher effort. That two-step approach is called re-running failures at higher effort.